**An older session can't get a new sandbox since its old one was deleted. During the `v1beta1` move, we skipped Secrets because an admission policy refused the patches. Related?**

It can be. In self-hosted Claude Managed Agents on GKE, omitting `secrets,` from the step 6 owner-reference loop is the right workaround when an admission policy refuses Secret edits:

```bash
for object in $(kubectl -n cma get pvc,pods,services -o jsonpath='{range .items[?(@.metadata.ownerReferences[0].apiVersion=="agents.x-k8s.io/v1alpha1")]}{.kind}/{.metadata.name} {end}'); do
  kubectl -n cma patch "$object" --type=json -p '[{"op":"replace","path":"/metadata/ownerReferences/0/apiVersion","value":"agents.x-k8s.io/v1beta1"}]'
done
```

The workaround brings a recurring chore. Each time a sandbox from before the move is deleted, you have to delete the Secrets whose names start with `<sandbox-name>-nonce`. If they stay, that sandbox's session can't get a new sandbox, so look for those Secrets and delete them.